Nadia runs IT for a hotel group on Claude Enterprise. A brand-voice workflow was approved months ago, and she now wants it mandatory, wants to see how it has changed, and wants something to paste into the staff newsletter.

All three jobs start on the "Inventory" tab of Organization settings > Plugins & skills, which lists approved skills and plugins. She finds the row and clicks the menu button at its end. From there she can:

- view details and files
- view version history
- choose how the item is offered under Default access: Available to install, Installed by default, Not available, or Required
- set access for specific groups under "Group access…"
- copy a link to share with users

Nadia picks Required under Default access, reads the version history, and copies the link for the newsletter.